**Extracting notes when a terminology connector is missing**

Extraction from clinical notes can proceed even when a lookup connector is unavailable. The affected fields are left unvalidated, marked `code_status: "unvalidated"` for terminology checks, and the final report names them. Which connectors are needed depends on the schema: one for each `check.via` value, the setting that says which connector a field's check goes through. Those connectors are the stated prerequisites of clinical-note-extract, a skill in the anthropics/healthcare GitHub repository.